# Reading groups from a list of objects in the Claude apps gateway

The Claude apps gateway signs developers in through an OIDC identity provider (IdP) and reads their group membership from the token. In the simple case, the `oidc.groups_claim` key in `gateway.yaml` names the claim that carries the groups. Some IdPs instead send roles in a list of objects, for example one entry per application. For those tokens, set `oidc.groups_jsonpath` in place of `groups_claim`.

The value is a JSONPath expression, a query that selects values inside a JSON document. The gateway accepts these parts of RFC 9535 JSONPath:

| Part | Selects |
| - | - |
| `.name` or `['name']` | a field |
| `[*]` | each entry in a list |
| `[?@.field=='value']` | the entries whose `field` is that string |

The three parts combine into one query. This one reads the role names from the entry whose `resource_id` is `<id>`:

```yaml
oidc:
  groups_jsonpath: $.user_authorization[?@.resource_id=='<id>'].permissions[*].name
```

The field names and `<id>` are placeholders for whatever your IdP uses, so replace them.

Choose the filter field with care. The list can hold entries for other applications, and their roles should not count as gateway groups. Filter on an ID that the IdP assigns rather than on a display name.

The key also has a version condition. Each gateway replica needs v2.1.331 or later, because an older gateway fails to boot when the key is present.